**`Session idle: end_turn` as the completion check**

`Session idle: end_turn` marks the end of the agent's turn in the Python async tools tutorial program for Claude Managed Agents (beta), which runs a deploy in the background and asks for a release note meanwhile. Look for it at the very bottom of the output:

```text
Session idle: end_turn
```

The text after the colon is the stop reason from the `session.status_idle` event. If a different reason appears there, the session went idle some other way.